While writing type definitions for a museum's booking back end, Amara reaches the part that explains why one of their Managed Agents deployments ran. She wonders whether one fixed shape is enough or whether her code must allow for alternatives.

It must allow for two. In the Deployment Runs reference of the Claude API beta, `BetaManagedAgentsTriggerContext` describes what triggered a deployment run, with trigger-specific metadata. It is defined as a union, meaning that a value is one type or the other:

```
BetaManagedAgentsTriggerContext = BetaManagedAgentsScheduleTriggerContext or BetaManagedAgentsManualTriggerContext
```

Amara therefore models it with two branches, one for `BetaManagedAgentsScheduleTriggerContext` and one for `BetaManagedAgentsManualTriggerContext`. Because the metadata is specific to the trigger, she works out which of the two she is holding before reading its details.